The MCP Enterprise Interest Group, which documents enterprise deployment requirements that the Model Context Protocol (MCP) does not address at the protocol level today, records two things for each requirement. One is the pain point, and the other is the enterprise opportunity that the requirement represents. The group includes the opportunity because closing these gaps is what unlocks broader enterprise adoption and value.